**I assumed our automation key could only touch the credentials it created itself. The ones our admins entered by hand in claude.ai are off limits to it, aren't they?**

That assumption is wrong. In the Claude Tag API (beta, Claude Enterprise only), `write:claude_tag` is the scope that lets an Enterprise Admin API key make changes. Any key with that scope can update or delete Bundle credentials that people added outside the API, including in claude.ai. The exception is read-only credentials, which the API can't update or delete. Limit who holds a key with `write:claude_tag`. A job that only audits credentials needs just `read:claude_tag`, the scope for reading.